**Q: What's the sequence of calls for starting a screen share capture in the Zoom plugin's Windows Meeting SDK example, and where can it bail out?**

The `startShareCapture()` function, from the partner-built Zoom plugin in Anthropic's knowledge-work-plugins repository, returns at once if the frame-receiving delegate `g_shareDelegate` doesn't exist. It then takes four steps:

1. It calls `StartRawRecording()` on the recording controller and returns on failure.
2. It calls `createRenderer(&g_shareRenderer, g_shareDelegate)` to obtain an `IZoomSDKRenderer`, again returning on failure.
3. It gets the sharing user's ID from the helper `getSharingUserId()` and stops if the ID is 0.
4. It subscribes the renderer with `subscribe(userId, RAW_DATA_TYPE_SHARE)` and prints an error if that fails.

The three SDK calls each return an `SDKError`, which the function compares with `SDKERR_SUCCESS`.